**Turning off the Web Fetch domain check**

Claude Code's Web Fetch runs a domain check against `api.anthropic.com`. Administrators of Claude Desktop on 3P (third-party) who want Code sessions to skip that check use the configuration key `skipWebFetchPreflight`. The same name exists in Claude Code managed settings, and the order between the two is fixed. When an organization separately deploys a managed-settings file containing that setting, the file's value wins over the one configured in Claude Desktop.